**Defaults of `multiagent_20261001`**

`multiagent_20261001` is a type for the `multiagent` block in Claude Managed Agents (beta), and it enables two features by default. Inline agents are agents that the orchestrator defines itself, and they would run on the orchestrator's model. Workflow runs have the server execute a program, written by the orchestrator, that runs many agents and combines their results. Setting both to disabled routes every delegated task to the worker listed in `predefined_agents`.

```python
multiagent = {
    "type": "multiagent_20261001",
    "subagents": {
        "type": "enabled",
        "inline_agents": {"type": "disabled"},
        "predefined_agents": [{"type": "agent", "id": worker.id}],  # existing worker agent
    },
    "workflows": {"type": "disabled"},
}
```